A coding bootcamp instructor is preparing a shared practice project. She wants one check on terminal commands, another on file edits, and a third at the moment work is declared finished, and she has to tell each check when to run.

In the hookify plugin from Anthropic's claude-plugins-official repository, the `event` field of a rule sets that moment. Five event types are supported:

- `bash` triggers on Bash tool commands.
- `file` triggers on the Edit, Write and MultiEdit tools.
- `stop` triggers when Claude wants to stop, for completion checks.
- `prompt` triggers on user prompt submission.
- `all` triggers on all events.

Her terminal check therefore uses `event: bash`, her edit check uses `event: file`, and her finish-line check uses `event: stop`. A rule about what students type would use `event: prompt`.